**Seeing a tab's network requests through the beta Messages API**

To learn which requests a browser tab has made, with the method, URL, status, MIME type and timing of each, the Claude Platform's beta Messages API offers a browser tool that lists them one entry per line. Its record covers only what was captured after the driver attached to the tab and after the previous read. A tab that predates the attach can therefore come back empty even though it did send traffic. This tool is `read_network`, whose input is typed as `BetaBrowserReadNetworkInput`.